**Q: No Summary tab in my hill-climb report for a Claude app. Bug?**

Probably not. Check how many variants are on disk in the flow directory. The report builder for eval hill-climbing (the `/claude-api hillclimb` workflow for improving a Claude-powered app against a fixed eval) comes in full and lite versions, and either can run with a single variant present: just `baseline/`, or no `_state.json` yet. In that state the full viewer shows only the Evals and Transcripts tabs. The Summary tab hides itself until there is a second variant to compare, so build the report again once a round has added one.